The `configs` array in the `agent_toolset_20260401` toolset switches individual tools on or off for a Claude Managed Agents agent (beta `managed-agents-2026-04-01`). Each entry gives a tool's `name` and an `enabled` boolean. For `web_fetch` and `web_search`, the recommended value is `false` unless the job as described needs the web, so a general-purpose or open-ended job keeps both off.

```json
{
  "type": "agent_toolset_20260401",
  "configs": [
    { "name": "web_fetch", "enabled": false },
    { "name": "web_search", "enabled": false }
  ]
}
```